Picture a script that only collects finished batch results and downloads files from Claude Models on Google Cloud (Anthropic managed), and never sends a message or counts tokens. Everything it does falls under `get` and `list` permissions on workspace resources. The predefined IAM role that holds all of those, and cannot send messages or count tokens, is `roles/claude.viewer`, shown as Claude Viewer.